**Does a console hook override a hook already on the computer?**

An admin may find that a developer's machine already has hooks in its Claude Code managed settings, and then deliver another hook from the Enterprise Admin Console. Neither one displaces the other. When Claude Code runs in the terminal or in VS Code, it runs the machine's hooks and the organization's `hooks` from the console. Three conditions apply to the console side: Claude Code is version 2.1.336 or later, the machine's managed settings name the organization, and the machine accepts the organization's commands.